An 87% reduction in customer support time and teams 30% more accurate are the figures Anthropic's enterprise page reported for a large transportation company in North America. By the company's own account, using Claude saved it millions, and it reinvested the money in upskilling customer support agents so they could focus on more complex issues requiring human care. The Anthropic product it uses is Claude Platform.